Time to merge, contributor count and cost are global metrics that humans already eyeball, and they can show whether an entire system of self-improving agents is improving. Beyond being tracked, they should be passed back to the improver agents, whose role is refining base skills from feedback. Rollout should follow a crawl-walk-run progression. Both recommendations are best practices from the team at Warp, which builds these agents on the Claude Platform.